**Q: My understanding is that the Financial Analysis plugin for Claude only builds new models from scratch and can't check work that already exists. Is that right?**

No, reviewing existing work is one of its stated uses. The Claude marketplace listing for Financial Analysis names four activities: building DCF (discounted cash flow) models, running comparable company analysis, structuring LBOs (leveraged buyouts), and reviewing financial models and pitch decks. The first three produce new models or analysis. The fourth applies to material that someone has already prepared, and it covers two kinds of it, namely financial models and pitch decks.